"Enforcement action", often shortened to "action", is the Claude Platform term for a restriction or ban placed by Anthropic on one of your user profiles (the records you create per end customer). For as long as the action stays open, Anthropic can refuse inference requests carrying that profile's ID, either some of them or all of them. The effect is limited to that profile, so requests from your other end customers aren't affected.